Setting up a new workstation, a DevOps contractor wants to pick several add-ons in Claude Code, install them together, and keep the one she uses daily easy to find among everything installed.

Claude Code's plugin dialog, where plugins are browsed, discovered and managed, handles this from the keyboard through the `Plugin` keybinding context. Space runs `plugin:toggle` to toggle a plugin's selection. I runs `plugin:install`, which installs the selected plugins. F runs `plugin:favorite`, which favorites the selected plugin so it sorts near the top of the Installed tab.

These are default keys. To mark plugins with a letter, she can run `/keybindings` and add a block to `~/.claude/keybindings.json`:

```json
{
  "bindings": [
    {
      "context": "Plugin",
      "bindings": {
        "m": "plugin:toggle"
      }
    }
  ]
}
```